**"It only does legal research"**

A team may assume that confining an assistant to one specialty restricts it enough to change its classification on Claude Platform. Two other facts settle the matter: whether customers phrase questions in their own words, and whether they receive Claude's answers as written. If both hold, an assistant for legal research, or for any other single field, is a promptable offering, the kind with open-ended instructions and open-ended output.